A company without extensive in-house AI expertise or resources can still customize a model, whatever the company's size, by Anthropic's account. "Anyone can fine-tune models seamlessly, no deep technical expertise required," Anthropic wrote on July 10, 2024. The statement concerns what it called an "Easy-to-use API," the one used for fine-tuning Claude 3 Haiku in Amazon Bedrock.